**`ending_date` on Get Skill Usage**

`ending_date` sets the exclusive end of a date range on the Claude API's Get Skill Usage endpoint (Claude Enterprise plan, `read:analytics` scope). It is a UTC date in YYYY-MM-DD format and is valid only together with `starting_date`. The value can be at most today and at most 366 days after `starting_date`. When omitted it defaults to today, resolved once when the first page is served and reused for the rest of the pagination sequence. This request covers March 1 through March 7:

```http
GET /v1/organizations/analytics/skills?starting_date=2026-03-01&ending_date=2026-03-08
```